An online retailer runs three agents on Claude Managed Agents (beta): one for returns, one for product copy and one for inventory checks. The engineering lead wants to know whether their work shows up in the company's overall spending, and which agent uses the most tokens, without writing a script.

The Claude Console answers both questions. Usage from Managed Agents sessions is counted in the organization's totals on two pages: the Usage page at `platform.claude.com/spending/api-usage` and the Cost page at `platform.claude.com/spending/cost`.

For the comparison between agents, the lead opens the **Usage** page and sets **Group by** to **Agent**. Token usage is then broken out for each agent, so the returns, product-copy and inventory agents can be read side by side.